**We're a .NET shop. Do we have to write the whole memory tool backend by hand, or is there SDK help outside Python?**

There is help for you. Four SDKs provide helper classes or functions for implementing the backend of the Claude API memory tool: Python, TypeScript, Java and C#. The backend is the part you supply, since the memory tool is client-side: it stores the files in the `/memories` directory that persist between sessions, and it handles the commands `view`, `create`, `str_replace`, `insert`, `delete` and `rename`.

Storage stays under your control when you use the C# helper. The reference implementations include no access control, so a multi-user application still needs per-user memory directories and authentication in its tool handlers.